**Comparing latency and errors across Claude products for a connector**

To check whether a published directory connector is slower from Claude Code than from Claude Desktop, an author needs latency figures for each client. The developer portal at claude.ai/directory/manage gives p50, p95, and p99 latency, an error rate, and a 7-day call count for each Claude product, with claude.ai and Cowork among the others shown. This is the Usage by product table. It covers a fixed set of Claude surfaces only, excludes Anthropic's internal monitoring traffic, and hides products below 50 calls. These beta metrics refresh daily, so numbers may trail by as much as 24 hours.